A consultancy is designing a report-writing agent for three clients. One calls Anthropic directly, one works on AWS and one on Google Cloud. The lead developer wants to know whether a single agent product reaches all three, and whether picking a certain model gets them out of pre-release status.

Claude Managed Agents is offered on four platforms: the Claude API, Amazon Bedrock, Claude Platform on AWS, and Claude Models on Google Cloud (Anthropic managed). It is in beta on each platform and in beta on every model, so choosing `claude-opus-5-6` over `claude-sonnet-5-6` leaves the status unchanged. On the three cloud platforms, some features and session behavior differ from the Claude API, so the developer should check each client's platform for those differences before reusing one design.